**Decision guide: what to do about "Instruction file not loaded" in Claude Code**

Memory files hold instructions that Claude Code loads for Claude. When one exists but a read restriction keeps it from loading, an interactive session shows a notice in the conversation view, with the reason in parentheses and the file on a `path:` line:

```text
Instruction file not loaded (a Read deny rule covers it):
path: .claude/rules/shared.md
```

**First, did you intend the restriction?** If so, leave everything as it is. The session carries on without that file's instructions. If you want the file loaded, the reason tells you which fix applies.

**The reason is `a Read deny rule covers it`.** One of your permission rules denies `Read` on this file. The rule can match the path as written, or the place that a link on that path leads to. Remove the rule or make it narrower.

**The reason is `it's read from outside your working directories, where reads are blocked`.** Two things are true at once: the setting `permissions.blockReadsOutsideWorkingDirectories` is on, and the file resolves to a location outside the working directories. Move the file inside them, or, when it is a link, move the link's target inside.

**The reason is `where it leads couldn't be worked out`.** One cause is a link that leads back to itself, either directly or by way of other links. Check for that. If you find such a loop, aim the link at a file that exists, or replace the link with a regular file.

All three fixes finish with the same step: start a new session.